**Opting a model lookup into a beta feature**

A request for Claude's model list, or for one model, sometimes needs an `anthropic-beta` header. Under API version `2026-10-21`, the ordinary Models methods of the SDKs have stopped taking that setting, whether it was `betas`, the C# and Go `Betas`, or Java's `.addBeta()`. Make the same call through the beta path instead. Java developers write `client.beta().models()`, and PHP developers write `$client->beta->models`. Go and C# capitalize it as `client.Beta.Models`, while Ruby, TypeScript and Python share `client.beta.models`.